**`400` with no error code from Claude Tag domain endpoints**

`400` with no error code, returned for a request about a domain entry (a Bundle's allow or block rule), has several possible causes in the Claude Tag API. These include:

* An update switched `action` between allow and block without sending `ports`, `methods`, and `path_patterns`.
* A list in `match` fell outside 1–100 items.
* A path pattern fell outside 1–1,024 bytes.

The Claude Tag API is in beta and is offered to Claude Enterprise organizations only.